**Detecting changes to a profile's Google data controls**

A region entering or leaving the `suspended` status, a retired key or bucket entry being removed, and a change to nothing but `last_checked_at` all leave the last-change time of a user profile's Google-managed data controls untouched. What moves that time is an update that changes a control, or another change in a region's status. The Claude API reports it in RFC 3339 format as `updated_at` on this beta object for Claude on Google Cloud's Agent Platform, so spotting a suspension requires reading the region statuses themselves.